`display_name` is the field that holds a custom role's name in Admin API responses for Claude Enterprise organizations. When Anthropic provisioned the role, the value can differ from the label shown in claude.ai, and Anthropic might change it. The role's `id` is what to store as a lasting reference. This Python SDK example retrieves a role by ID and prints both fields:

```python
client = anthropic.Anthropic()

role = client.beta.organization.rbac_roles.retrieve("rbac_role_01CdEfGhIjKlMnOpQrStUv")

print(f"id: {role.id}")
print(f"display_name: {role.display_name}")
```